**How do I take a Claude Tag bundle off a channel, and which ID goes in the URL?**

Send `DELETE /bundles/{bundle_id}/targets/{id}`, where `id` is the one that came back when you attached the bundle. Have your workflow save that value at attach time.

Targets are the Slack channels and workspaces that a bundle is attached to. In the Claude Tag API, `GET /bundles/{bundle_id}/targets` lists them, and `POST` on the same path attaches the bundle to a channel or a workspace. Each path starts with `https://api.anthropic.com/v1/organizations/claude_tag`. The `POST` and `DELETE` requests need a key with the `write:claude_tag` scope. The API is in beta and available to organizations on a Claude Enterprise plan.